**Four prompting techniques for JSON from Claude**

An application that calls Claude through the Anthropic Python SDK often needs JSON that `json.loads` can read, yet a reply may arrive with prose around it. The Claude Cookbook recipe "Prompting Claude for JSON mode", published March 3, 2024 and run on the legacy model `claude-haiku-4-5`, handles this without constrained sampling. It names four techniques: string parsing, a partial assistant message, a stop sequence, and XML tags around each JSON output.

String parsing leaves the prompt alone. When Claude Haiku 4.5 was asked for a dictionary of famous athletes and their sports, the reply opened with an introductory sentence and then gave the JSON. Slicing from the first opening brace to the last closing brace recovers the object:

```python
import json

def extract_json(response):
    json_start = response.index("{")
    json_end = response.rfind("}")
    return json.loads(response[json_start : json_end + 1])
```

A partial assistant message, called prefill, ends the request with the first words of Claude's own turn, such as `{"role": "assistant", "content": "Here is the JSON requested:\n{"}`. The reply then continues from inside the object, so no preamble appears, and the caller adds the `{` back before parsing. This has a cost: Claude loses the chance to reason in a chain of thought before the JSON starts. It also has a hard limit. Only Claude Haiku 4.5 accepts prefill, while Claude Opus 5.5, Claude Sonnet 5.5, Claude Fable 5.1 and Claude Haiku 5.5 answer a request ending in an assistant message with a 400.

A stop sequence deals with the other end of the reply, removing text that would follow the JSON. XML tags, the fourth technique, label each JSON output so that code can collect it afterward from a more complex reply.